**Is source attribution something the Claude API does natively? My impression was that you had to prompt Claude to quote things and hope for the best.**

It's native. On January 23, 2025, Anthropic launched the citations capability in the Claude API, which lets Claude provide source attribution for information, meaning that an answer can point to where its content came from. Two document types arrived in the Messages API on the same date: plain text documents and custom content documents. If your material is ordinary text, the Messages API has accepted it as a plain text document since that release. Look at citations before you build an attribution scheme out of prompt instructions alone.